**Q: A few developers say signing in to Claude Code keeps failing. We already collect OpenTelemetry logs. Will the error text be in there?**

The failure will be there, but the raw error message is never included. Claude Code logs the event `claude_code.auth` when `/login` or `/logout` completes. Its `action` is `"login"` or `"logout"`, `success` is `"true"` or `"false"`, and `auth_method` gives the authentication method, such as `"oauth"`.

When the action fails, `error_category` gives a categorical error kind. If it failed with an HTTP error, `status_code` holds the HTTP status code as a string. To investigate the sign-in problem, filter for `action` `"login"` with `success` `"false"`, then group by `error_category` and `status_code`.